**Blocking traffic that URL checks never see**

Some of a browser's traffic escapes every URL check, so a Claude agent built on the beta browser toolset in the Python or TypeScript SDK needs a barrier at the network level. That barrier can shut out private addresses and link-local ones, including the cloud metadata address `169.254.169.254`. It takes the form of egress rules on the browser's container. Loopback is the exception to plan for: when the rules are enforced outside the container, `localhost` and `127.0.0.1` stay reachable.